Checking which rate limits currently apply to your Claude API requests takes a visit to the Developer Console. The current limits are displayed there in a dedicated tab called Rate Limits. Developers have been able to view their API rate limits in that tab since its release on June 27, 2024.